**Five misconceptions about Claude beta headers**

The `anthropic-beta` header opens experimental features and new model capabilities on the Claude API ahead of their arrival in the standard API.

**"A beta comes with the same terms as a standard feature."** It may not. Rate limits or pricing can differ, some regions may lack it, breaking changes can arrive with notice, and deprecation or removal is possible.

**"A request may contain only one `anthropic-beta` header."** The Claude API reads all of them. Three separate headers for `feature1`, `feature2` and `feature3` (placeholder names) equal the single line `anthropic-beta: feature1,feature2,feature3`.

**"Repeated headers therefore work everywhere."** Claude Models on Google Cloud (Google managed) reads one `anthropic-beta` header and disregards the others, leaving their betas inactive. A single comma-separated header is the form to send there. It is also the form for Claude Models on Google Cloud (Anthropic managed), Claude Platform on AWS and Claude in Microsoft Foundry.

**"Amazon Bedrock has one rule for betas."** The rule depends on the API. Claude in Amazon Bedrock, which uses `bedrock-mantle` endpoints, expects the `anthropic-beta` header. The InvokeModel API looks in the request body instead of a header, at an array with one name per element, such as `"anthropic_beta": ["feature1", "feature2"]`.

**"SDK users must set endpoint-specific beta headers themselves."** Beta APIs for agents, sessions, environments, tunnels and memory stores do require a feature-specific header on each request. A Claude SDK's beta namespace, `client.beta` or its equivalent in another language, supplies the correct one automatically. Adding it by hand is a task for raw HTTP requests only.